**Which endpoint does the data handling status of citations cover?**

*I know Claude's citations feature is marked eligible for zero data retention and HIPAA. What I want is the exact scope: which API path does that status refer to?*

The path is `/v1/messages`. It is the one endpoint listed as applicable for the data handling status of citations, the Claude API feature that attaches exact supporting passages from your documents to Claude's claims. Both statuses refer to that endpoint: eligibility for zero data retention (ZDR), where restrictions apply to Covered Models, and eligibility for HIPAA readiness. This lines up with how the feature is offered, since citations are used through the Messages API and are not available in Managed Agents.